Shoppers who want to stay within a budget, stick to a brand, require certain features, favor well-rated items or buy from stores they prefer can filter their results on each of those points. They can also check live availability, see prices and read store details. The Claude marketplace listing for the Glovo plugin attributes these refinement and viewing options to Glovo in Claude.